**Refactoring log: replacing a hand-written TypeScript loop with the tool runner**

**Starting point.** An agent on `claude-opus-5-6` drove Claude's browser use tool through `MyBrowser`, a driver built on the TypeScript SDK's browser toolset (beta). It looped over `client.beta.messages.create` with `tools: [browser.toJSON()]` and answered each call through `browser.toolResult(call)`.

**Change 1: pass the instance.** The tool runner, which runs the agentic loop for you, accepts the driver object itself, so `toJSON()` went away. A Python port would have had nothing to edit here, because `tools=[browser]` serves both styles.

**Change 2: turn on early start.** With `stream: true` and `runToolsEagerly: true`, a browser call can begin before the response ends. The Python spelling is `stream=True, run_tools_eagerly=True`.

**Change 3: read streams.** The runner is iterated with `for await`, and each message comes from `await stream.finalMessage()`. Python's version iterates with `for` inside `with MyBrowser(backend, url_policy=url_policy) as browser:` and calls `stream.get_final_message()`.

```typescript
const client = new Anthropic();
const browser = new MyBrowser(backend, { urlPolicy });
try {
  const runner = client.beta.messages.toolRunner({
    model: "claude-opus-5-6",
    max_tokens: 1024,
    tools: [browser],
    messages: [{ role: "user", content: "Open example.com and tell me the page heading." }],
    stream: true,
    runToolsEagerly: true
  });
  for await (const stream of runner) {
    console.log(await stream.finalMessage());
  }
} finally {
  await browser.close();
}
```

Here `backend` is the project's wrapper around its automation library, and `urlPolicy` is the function that vets `navigate` URLs.

**Left as it was.** The `finally` block stayed, and so did the driver's own `close`. It awaits the base class before touching the backend, which ensures that no call is still using the browser at shutdown:

```typescript
override async close(): Promise<void> {
  await super.close();
  if (!this.backend.closed) {
    await this.backend.close();
  }
}
```